**Go SDK: I left `MemorySyncDeletions` unset in my `EnvironmentWorkerOptions`. Unset means off, yes?**

The opposite. For Claude Managed Agents self-hosted workers, the zero value of that field is `environments.MemorySyncDeletionsEnabled`. Omitting it leaves delete propagation on, so a memory file removed in the sandbox is deleted from the memory store once a later sync confirms it's still missing.

The Go SDK provides a constant for each of the three modes: enabled, log-only and disabled. Log-only runs the same checks but just logs the would-be deletes, while disabled never deletes from the store. To select log-only explicitly:

```go
environments.EnvironmentWorkerOptions{
    Workdir:             "/workspace",
    MemorySyncDeletions: environments.MemorySyncDeletionsLogOnly,
}
```

Whichever constant you pick, the worker uploads and downloads memory files as usual.